Fans of a strategy video game maintain a wiki, and a volunteer is writing a validator for the passages that the wiki's assistant sends to Claude. He needs to know which keys are mandatory and which can be skipped.

The passages travel as search result content blocks in the Claude Messages API. Four fields are required: `type` (a string, exactly `"search_result"`), `source` (a string), `title` (a string) and `content` (an array of text blocks). Two object fields are optional: `citations`, whose boolean `enabled` turns citations on, and `cache_control`, which holds cache settings such as `{"type": "ephemeral"}`.

```json
{
  "type": "search_result",
  "source": "kb://unit-archer",
  "title": "Archer Unit Stats",
  "content": [
    {"type": "text", "text": "Archers gain range on hills."}
  ],
  "citations": {"enabled": true},
  "cache_control": {"type": "ephemeral"}
}
```

The validator can accept a block without `citations`, but such a block has citations disabled, which is the default.